Node.js, Python, Go and Rust are the four kinds of project that can receive OpenTelemetry instrumentation through a dedicated command in Firetiger's Claude Code plugin. Templates specific to the project's framework are used for the work, and credential management is automatic. A developer who wants this instrumentation added to such a project runs `/firetiger:instrument` from the Firetiger plugin.